Legitimate interests under GDPR is the basis FullEnrich says it relies on for two of the services described in its Claude marketplace listing. In those two cases the company describes itself as an independent controller and points to its Privacy Policy for the details. Responsibility for using the results lawfully still rests with each customer. The services in question, both drawing on professional profile data that FullEnrich obtains from data providers, are Search and Reverse Email Lookup.